Oren, an Owner at an engineering consultancy on Claude Enterprise, sits down to give his five-person help desk access to Anthropic's human team. He has their names ready, but the company has never organized its Claude users into any groups.

He has one step to finish first. The Support contacts setting grants human support by group, and the groups he wants to designate must already exist in organization settings before he configures it. There are two ways to get them there. Groups can be synced from the company's identity provider through SCIM, or they can be created manually. Oren can sync a help desk group if his identity provider has one, or build it by hand. Once the group exists, he can select it in the Support contacts section.